An agent that drafts event itineraries works in stages: it finds venues, then compares caterers, then builds a schedule. The developer would like the conversation condensed when a stage ends, because a token count could be reached halfway through a comparison.

The tool runner, the Claude SDK helper that drives tool-using conversations, has a method for choosing the moment of compaction yourself. Compaction means replacing a long conversation with a summary. In the TypeScript SDK for API version `2026-10-21`, the call on a runner created with `client.beta.messages.toolRunner()` is:

```typescript
runner.compactBeforeNextTurn();
```

In the Ruby SDK, the equivalent is `#compact_before_next_turn`, called on the runner that `client.beta.messages.tool_runner` returns. The itinerary agent calls the method at the end of each stage. For automatic compaction at a token threshold, the other route is a `compact_20260112` edit with an `input_tokens` trigger in `context_management`.